A solar installer dropped a panel brand and wants the matching sizing plugin gone from Claude. The developer's script sent the removal, ignored the response, and told the field team it was done. The plugin was still listed that evening.

The plugin lives in the library marketplace, which a Claude Enterprise organization's first upload creates. Before the Plugins API can delete such a plugin, its skills have to be withdrawn from claude.ai, and that step needs the organization's customer-managed encryption key. While the key is unavailable, `DELETE /v1/organizations/plugins/{plugin_id}` can return `400 cmek_key_disabled`, in which case the plugin is not deleted. A `503` is also possible. The script should read the response before announcing anything, and send the delete again once the key is restored.